Claude Opus 4.6, Claude Sonnet 4.6 and Claude Mythos Preview are the models whose Messages API `thinking` field accepts both `"adaptive"` and `"enabled"`. On all three, use `"adaptive"`, which lets Claude determine whether and how much to think. Their other behavior differs:

| Model | No field | `"disabled"` | `"enabled"` |
| --- | --- | --- | --- |
| Opus 4.6, Sonnet 4.6 | Off | Off | Extended, deprecated |
| Mythos Preview | Adaptive | 400 error | Extended |